**Briefing for operators: markdowns on slow-moving stock**

This briefing is for staff using the merchant agent from Anthropic's `anthropics/commerce-agents` repository. It covers what the agent's pricing-promotions skill tells Claude to do when an item is not selling.

A slow mover handed over from inventory-operations arrives with its units, age and pace. Claude is told to add the margin room from pricing context, the per-listing data returned by `get_pricing_context`, and then say which way the numbers point. The markdown is staged only if you pick it.

Expect the suggestion to be sized to your goal. Whether you said you want to clear a slow line, lift margin, hold volume or fill particular dates, the skill asks for the smallest move that plausibly gets there. You may be offered something other than a cut first, when it fits: a shorter window, a narrower scope, or keeping the price where it is. Any predicted effect should be worded as an expectation, resting on `demand_signal` or the pace figures.

Your standing repricing rules and price bands are part of the host's configuration. They reach the agent as the range and caps that pricing context returns. When a floor settles the answer, Claude is told to say what kind of floor it is, using `min_price_basis`, which shows whether the floor is the item's cost or a store rule.

The skill describes a price proposal as "a few figures the tools returned, one staged change, and its preview." Merchant writes in this repository stay staged until a person approves them, and the preview is what you decide from.